Switching a freight-quoting tool to Claude Opus 5.6 broke it. The Claude API now answers with HTTP 400 and this body:

```json
{
  "type": "error",
  "error": {
    "type": "invalid_request_error",
    "message": "In order to access this model, your organization or workspace must have data retention enabled."
  }
}
```

The cause is the data retention configuration. Claude Opus 5.6 is a Covered Model, one that requires 30-day retention unless the organization qualifies to use it with zero data retention. When the configuration doesn't meet a Covered Model's requirement, the Claude API returns this `invalid_request_error`. The Claude Mythos models differ: they return a 404 `not_found_error`.

An organization with a legacy zero data retention (Legacy ZDR) arrangement can fix the error by selecting **Standard data retention** for the workspace on the Claude Console **Data retention** page and accepting the terms.